**Q: Surely the top of the page still shows the seller's name, even when the Investment Banking plugin's teaser skill drafts it? What else would go there?**

No, the company's name stays off the page. The teaser skill in the Investment Banking plugin of Anthropic's anthropics/financial-services repository drafts anonymous teasers, so its header carries three other things. The first is a deal code name in the form "Project [Name]". The second is a sector descriptor, and the skill's example is "Leading Specialty Industrial Services Platform". The third is the label "Confidential — For Discussion Purposes Only". Between them, the code name and the descriptor let a reader refer to the deal and understand the kind of business on offer without being told which company it is.